A translation bureau wants a searchable archive of the work its linguists do in Claude Enterprise. Today each linguist copies finished conversations into a shared folder, when they remember to. A developer is asked to collect the material automatically.

The Compliance API can read this content. The developer needs an Enterprise Admin API key with `read:compliance_user_data`, one of the scopes (named permissions) that a key can hold. It reads these records:

- Chats, files, projects and artifacts
- Session transcripts
- Organization users
- User preferences, which is in beta
- Group members

For the archive, chats and files are the content, while organization users and group members tell the developer who is in the organization and its groups. The scope reads only; deletion falls under `delete:compliance_user_data`. Like every Compliance API scope, `read:compliance_user_data` works only while the Compliance API is on.